**`managed_settings.helper.state`**

`managed_settings.helper.state` gives the state of the policy helper that the selected MDM or file source configures, on Claude Code's `claude_code.managed_settings_resolved` OpenTelemetry event (v2.1.274 or later). `"ok"` means the helper's output serves as the managed settings. `"none"` means no helper is configured, or the source that configures it isn't an MDM policy or managed settings file. If the helper's last run failed, the value is `"bad_path"`, `"not_a_file"`, `"exit_nonzero"`, `"timed_out"`, `"oversize"`, `"parse_failed"`, `"envelope_invalid"`, or `"schema_rejected"`.